# Decision guide: does this belong in CLAUDE.md?

CLAUDE.md is a configuration file that gives Claude Code project-specific context. Anthropic's guide to these files, dated November 25, 2025, supplies criteria for judging any candidate addition.

**Is it sensitive?** If so, leave it out. The guide warns against including sensitive information, API keys, credentials, database connection strings or detailed security vulnerability information, and the warning applies especially when the file is committed to version control. The file becomes part of Claude's system prompt, so the guide says to "treat it as documentation that could be shared publicly."

**Does it solve a real problem?** By the guide's account, the most effective CLAUDE.md files do three things. They document the commands a developer types repeatedly, they capture the architectural context that takes ten minutes to explain, and they establish workflows that prevent rework. Material of these three kinds is a strong candidate.

**Does it describe what the team actually does?** The file should mirror how the team really develops software. Theoretical best practices that sound good but don't match reality fail this test.

**Is it there only for completeness?** The guide acknowledges the temptation to write a comprehensive CLAUDE.md right away and tells readers to resist it. Its reason is that CLAUDE.md is added to Claude Code's context every time, so from a context engineering and prompt engineering standpoint the file should stay concise.

**Is it useful but long?** One option the guide gives is to break the information into separate markdown files and reference those files from inside CLAUDE.md.